**Q: I'm building a report on which of our Claude Enterprise members have gone quiet. Is there a "last seen" value in the analytics API?**

There is. Rows returned by the Claude API's List User Activity endpoint, `GET /v1/organizations/analytics/users`, can carry `last_activity_date`, an optional string or null in YYYY-MM-DD form. It names the most recent UTC day on which that user had any counted activity inside the window you requested, so it is not an all-time "last seen" date. Write your parser so the key can be missing: while last-activity reporting is not enabled for your organization, the field is omitted from the response entirely. The endpoint itself needs a Claude Enterprise plan and an API key with the `read:analytics` scope.